**How do I show my team which fix actually helped?** *We patched three things that were invalidating Claude Opus 5.5's thinking blocks, and people want evidence.*

Keep the fixes separate and measure around each one. In a preserved-thinking migration on the Claude API, every cause of broken thinking gets its own diff, and the diffs are numbered in the order of application. Next to each change, give the break share (the share of conversations with a break) before and after. For a change tagged *applied and measured*, add the first-break turn before and after as well.

The production setting, `"error"` or `"drop_block"`, is a further diff of its own. It comes last and needs explicit approval.